**Q: Which host does the Palmate plugin for Claude connect to? I assumed it was api.palmate.ai.**

That's right. The Palmate plugin in the Claude marketplace includes a connector, also named Palmate, and it connects to `api.palmate.ai`. The connector is one of the plugin's listed components. The others are a skill named palmate and two commands, `/change-request` and `/request-status`. The plugin as a whole is described as a way to read your chatbot projects, conversations and statistics, run WhatsApp templates and campaigns, and ask Palmate for changes from Claude.